An animal shelter network has volunteers building an adoption-profile writer, a donor-letter drafter and an intake summarizer on the Claude API. The coordinator fears a surprise bill and a growing list of former volunteers with access, and is about to start creating workspaces, the divisions of a Claude Platform organization, one request at a time.

Recommended practice puts planning first: decide the structure before creating any workspace, thinking about billing, access control and usage tracking needs.

Limits come after that. Spend limits cap a workspace's monthly spending, and rate limits restrict requests, input tokens or output tokens per minute. They prevent unexpected costs and ensure fair resource distribution, so that one tool doesn't crowd out the others. They can keep a workspace below the organization's limits but can't raise those limits.

The coordinator should also review workspace membership periodically, so that only appropriate users keep access as volunteers come and go.